**Surely any Opus can advise Haiku 5.5?**

*Opus outranks Haiku, so I assumed `claude-opus-4-6` would be a fine advisor for `claude-haiku-5-5`. Right?*

No, family names don't decide it. The Claude API advisor tool (beta) accepts only specific pairs of executor (the request's `model`) and advisor (the tool's `model`). For a `claude-haiku-5-5` or `claude-sonnet-5` executor, neither `claude-opus-4-6` nor `claude-sonnet-4-6` is valid, and the request returns `400 invalid_request_error`.

Both executors accept the same advisors: `claude-mythos-5-2`, `claude-fable-5-2`, `claude-mythos-5-1`, `claude-fable-5-1`, `claude-mythos-5`, `claude-fable-5`, `claude-opus-5-6`, `claude-sonnet-5-6`, `claude-opus-5-5`, `claude-opus-5`, `claude-opus-4-8`, `claude-opus-4-7`, `claude-sonnet-5-5`, `claude-sonnet-5` and `claude-haiku-5-5`. The oldest Opus available is therefore `claude-opus-4-7`. A `claude-opus-5-6` advisor also needs an organization that meets its data retention requirement; otherwise use `claude-opus-5-5`.